**Keeping the `/model` Default option inside a gateway policy's list**

To have the Default choice in Claude Code's `/model` land on a model from the developer's own policy list, a Claude apps gateway administrator sets `enforceAvailableModels: true`. Placing it in the `match: {}` catch-all, which matches everyone who authenticated, passes it down to specific policies:

```yaml
managed:
  policies:
    - match: { groups: [eng-contractors] }
      cli:
        availableModels: [claude-sonnet-4-6]
        permissions: { deny: ["WebFetch", "WebSearch"] }
    - match: {}
      cli:
        availableModels: [claude-opus-4-8, claude-sonnet-4-6, claude-haiku-4-5]
        enforceAvailableModels: true
```

Group policies come ahead of the catch-all in `gateway.yaml`. Here contractors are held to Sonnet 4.6 without `WebFetch` or `WebSearch`.